An approval gate, the point where a skill asks the owner before acting, must state what will happen before it asks, according to the skill authoring reference in Anthropic's Small Business plugin. The reference gives this pair:

```
Good: 6 chase emails, one per carrier, totaling USD 2,340 in discrepancies,
      from your address. Send them?

Bad:  Ready to proceed?
```

The bad version asks the owner to approve something they can't see, which the reference calls a rubber stamp rather than consent. It considers three to five gates per skill healthy and says nine means the skill is worse than doing the task by hand.